Deepa runs nightly data jobs, and when one fails she retypes a summary of the error into Claude Code from memory, then paraphrases the config file. Details go missing each time. If she already has the thing Claude needs, Claude Code lets her hand it over directly, which works better than describing it. There are three ways:

- For a file, she types `@` followed by the path, and the file's contents are included in her message.
- For an image, she pastes the screenshot of a design or an error into the prompt.
- For command output, she pipes it in from her shell:

```bash
cat error.log | claude -p "what's going on here"
```

For last night's failure, she pipes the log with that command. For tomorrow's dashboard redesign, she will paste the mockup screenshot.